**When exactly does `runner_pool_restricted` show up in Claude Tag Terraform runs, and how much of the apply survives?**

It appears whenever an apply would change or clear the ID of a restricted runner pool that a channel or workspace stores. A first apply can trigger it, and so can an apply of `settings = {}`. None of that resource's changes are stored, so an edit to `model` in the same apply is dropped too.

This also means the failures can begin without any code change. Once an organization owner moves the channel or workspace onto a restricted pool, every apply fails until `environment_id` holds that pool's `ccpool_` ID, which the data source returns in `settings.environment_id`. The Claude Tag API is in beta, for Claude Enterprise organizations only.